**Q: Someone posted the wrong thing in chat while our Zoom webinar was running. Could our integration have removed it?**

The Zoom Meetings API has an operation for that. It deletes one chat message in a live webinar, identified by the webinar ID and the message ID:

```
DELETE /live_webinars/{webinarId}/chat/messages/{messageId}
```

Its operation ID is `deleteWebinarChatMessageById`, and the Zoom plugin's reference in Anthropic's knowledge-work-plugins repository summarizes it as "Delete a live webinar message". The path starts with `/live_webinars`, not `/webinars` or `/past_webinars`, and it is relative to the base URL `https://api.zoom.us/v2`. That reference advises checking the Zoom API Hub operation page for the exact scopes before implementing any operation.